An architecture firm is bringing its staff's personal Claude accounts under one organization, and Lena, a junior designer, worries about the unspent usage credits she paid for herself. Usage credit purchases are normally non-refundable, but a few account changes are treated differently.

Credits bought directly from Anthropic are refunded in these cases:

- The person upgrades to a Team plan in place.
- The person moves a personal account to an organization, for example with Bring what you can.
- The person closes the personal account with Start fresh.
- The account closes at a domain claim deadline.

Lena bought her credits directly from Anthropic, so moving her account with Bring what you can returns the unused ones. Whatever she already spent is gone, since credits that have been used are never refunded. Simply cancelling a subscription or deleting an account is not on this list.